`reasoning_effort` is ignored by Claude's OpenAI SDK compatibility layer, and a `thinking` value of `{"type": "adaptive"}` returns a 400 error, so neither lets OpenAI SDK code ask for adaptive thinking. The layer reaches that mode by conversion instead. On models that reject `enabled` in the native Claude API, it turns a `thinking` type of `enabled` into adaptive thinking. Such a request still has to contain `budget_tokens`, even though the number has no effect on those models.